**Decision guide: does Ads Creation & Copy - Automations.app cover the job?**

Ads Creation & Copy - Automations.app is a Claude marketplace plugin for paid advertising. The questions below match common needs against what its listing claims.

*Which platform is the ad for?* The listing says the plugin drafts Meta Ads for Facebook and Instagram, responsive search ads for Google Ads, TikTok Ads, LinkedIn Ads, and YouTube Ads. A campaign on any of these falls within the stated scope. In the case of Google Ads, responsive search ads are the format that the listing names.

*Is the task something other than a first draft of an ad?* Several follow-on jobs are listed. The plugin drafts retargeting copy, meaning ad text aimed at people who have already encountered the business. It plans creative A/B tests, in which two versions of an ad are compared. It also carries out audits on two subjects: landing-page message match, which concerns whether the page agrees with the ad that leads to it, and conversion tracking.

*Is an ad account available?* The answer does not decide the matter, because the listing states that no ad account is required.

*Is lead capture wanted?* Poptin lead capture is offered, and the listing marks it as optional. A user who wants a way to collect leads can take it up, and a user who only wants ad copy, test plans, or audits can leave it aside.